`invalid_request_error` with HTTP 400 is what the Claude API returns once usage reaches a spend limit that the organization set for itself. The message begins with one of two phrases, the second for a workspace limit:

```text
You have reached your specified API usage limits
You have reached your specified workspace API usage limits
```

The message also states when access resumes. Raising the limit or removing it brings access back before that time.